**Q: What was wrong with how Anthropic handled sales inquiries before its buying agent?**

Volume overwhelmed it, according to Carl Johnson, a sales development leader at Anthropic, writing on September 30, 2026. In the old inbound process, a buyer filled out the Contact Sales form, a business development rep (BDR) qualified the lead, and an account executive took it over. Anthropic received tens of thousands of inbound requests every month, and the BDR team couldn't keep up. Prospects sometimes waited multiple days to hear back. Most of their questions were simple ones that the documentation already covered, such as what a plan costs, whether there is a seat minimum, or whether Anthropic can meet HIPAA's contract requirements.